Commuters using a language-practice app lose signal in tunnels, and the agent's half-typed reply freezes on screen. The developer, building on Claude Managed Agents, looks for a way to fetch the missing fragments.

Missed live preview deltas (the incremental `event_delta` text) cannot be re-requested. The consolidation pattern recovers the finished result: reopen the stream, fetch event history, and dedupe by event ID. History returns any buffered events, such as a complete `agent.message`, emitted during the gap. In the Python SDK:

```python
def connect_with_consolidation(client, session_id):
    stream = client.beta.sessions.events.stream(session_id=session_id)
    history = client.beta.sessions.events.list(
        session_id=session_id,
    )
    seen = set()
    for ev in history:
        if not ev.processed_at:
            continue  # still queued
        seen.add(ev.id)
        yield ev
    for ev in stream:
        if ev.id not in seen:
            seen.add(ev.id)
            yield ev
```

The app replaces the frozen fragment with the buffered message that has the same `id`.